**Can I skip the agent and just open a Claude Managed Agents session directly in Ruby?**

No. A session needs an agent that already exists, which makes creating the agent the required first step. In the Anthropic Ruby SDK, call `client.beta.agents.create()` before starting any session, then point the session at the result:

```ruby
agent = client.beta.agents.create(
  name: "Coding Assistant",
  model: :"claude-opus-5-6",
  system_: "You are a helpful coding assistant."
)

session = client.beta.sessions.create(
  agent: agent.id,
  environment_id: environment.id
)
```

In this example `environment` is the object returned earlier by `client.beta.environments.create`. The ordering doesn't mean you create an agent for each session. Agents persist, so one create call during setup gives you an ID that all later sessions reuse.